**Q: I figured Anthropic's mcp-builder skill would steer me to Python for an MCP server. Is that its recommended language?**

No, TypeScript is the recommended language. The mcp-builder skill in the anthropics/skills repository does cover Python (FastMCP) for building MCP (Model Context Protocol) servers, but its recommended stack names TypeScript.

The skill gives several reasons. TypeScript has high-quality SDK support and good compatibility in many execution environments, with MCPB given as an example. The skill also makes the general claim, without naming a particular model, that AI models are good at generating TypeScript code, and that they benefit from the language's broad usage, static typing and good linting tools.